**Review: corrections to a draft onboarding tip sheet for Claude**

A colleague drafted four tips for new users of Claude on a paid plan (Pro, Max, Ultra, Team or Enterprise). Each one needs a fix. Two of them involve automatic context management, in which Claude summarizes earlier messages as a conversation approaches its context window limit. The feature works only when code execution is enabled.

**Draft:** "Long chats cost nothing extra because Claude manages context for you."
**Correction:** A longer conversation that triggers automatic context management draws more heavily on the user's usage limit.

**Draft:** "If Claude is 'organizing its thoughts', the early part of your chat has been deleted."
**Correction:** That behavior signals automatic context management at work. Earlier portions get summarized, but the full chat history is preserved and Claude can still reference it.

**Draft:** "A project loads all of its content into every conversation."
**Correction:** Projects rely on retrieval-augmented generation, or RAG. Only relevant content is loaded into the context window, and this is how a project lets Claude handle larger amounts of information.

**Draft:** "Put every detail you can think of into the project instructions."
**Correction:** Keep project instructions concise, which helps make the most of the context window, the token capacity of the conversation. Claude performs best when the instructions give general context around the project, key guidelines and Claude's role.